Developers who combine a cheaper Claude model with a frontier model commonly divide the labor in one of two ways. One way has a model carry out the task and pass the difficult decisions to another model. The other way has a model hand high-volume work to less expensive models. On Claude Platform, the first arrangement is the executor-advisor pattern and the second is the orchestrator-worker pattern, and together they are the two common multimodel patterns.